**AgentCore log group name mismatch in the long-horizon coding agent demo**

LEARNINGS.md in the archived GitHub repository anthropics/riv2025-long-horizon-coding-agent-demo, built for the AWS re:Invent 2025 demo, records a log group naming error. The Makefile configured OTEL to export logs to the first name below, while AWS Bedrock AgentCore actually creates the second. `<RUNTIME_ID>` stands for the AgentCore runtime ID.

```
/aws/bedrock-agentcore/runtimes/<RUNTIME_ID>
/aws/bedrock-agentcore/runtimes/<RUNTIME_ID>-DEFAULT
```

The ADOT sidecar uses the `x-aws-log-group` header to route logs. With the wrong name in that header, CloudWatch never received any container logs, even after the IAM permissions were fixed.